**Decision guide: which part of the Excel demo agent's setup serves which spreadsheet job**

The Excel demo agent in `excel-demo/agent` of the anthropics/claude-agent-sdk-demos repository works through the xlsx skill. Its setup consists of Python 3.13.5, LibreOffice, and a Python virtual environment in `.venv` that contains two packages, `openpyxl` and `pandas`. Each piece has a stated purpose, which can be matched against the jobs that the skill supports.

**You want a new spreadsheet with formulas and formatting.** The xlsx skill provides this. The package meant for creating Excel files with formulas and formatting is `openpyxl`.

**You want to change a spreadsheet that already exists.** The skill modifies existing spreadsheets and preserves their formulas while doing so. Editing Excel files is the other half of the purpose of `openpyxl`.

**You want to understand the data.** Reading and analyzing spreadsheet data is one of the skill's capabilities, and data analysis and visualization is another. The environment includes `pandas` for data analysis and manipulation.

**You want the formulas computed again.** Formula recalculation is the job for which LibreOffice is part of the setup. The skill includes a script named `recalc.py` that uses LibreOffice to recalculate all formulas in the file that it is given.

**You want to know whether any formulas are broken.** The same `recalc.py` script answers this question. It checks for spreadsheet errors such as #REF! (an invalid reference) and #DIV/0! (division by zero), and it returns JSON with the error details.